**Q: Writing a deployment manifest for a Java service on Claude Models on Google Cloud (Google managed). What environment does the SDK expect?**

If the service creates its backend with `VertexBackend.fromEnv()`, set two variables: `CLOUD_ML_REGION` and `ANTHROPIC_VERTEX_PROJECT_ID`. For authentication, `fromEnv()` relies on Application Default Credentials, so those must be available where the service runs.

`VertexBackend` comes from `com.anthropic:anthropic-java-vertex`, installed alongside `anthropic-java` in the Anthropic Java SDK. Pass it to the client builder:

```java
AnthropicClient client = AnthropicOkHttpClient.builder()
    .backend(VertexBackend.fromEnv())
    .build();
```

`VertexBackend.builder()` is the other way to create the backend. All of this applies to the Google managed offering; the Anthropic managed offering on Google Cloud has a separate backend, `GoogleCloudBackend`.